Someone on an aquarium-supply store's team kicked off a large batch job against Claude last Tuesday. The manager opens the Google Cloud project's audit records to see the request and finds no entry for it.

With Claude Models on Google Cloud (Anthropic managed), the Claude API run by Anthropic through a Google Cloud project, Cloud Audit Logs sorts each API route into one of two log types. Batches fall under Data Access logs, as do most routes: messages, files, skills, models, and Claude Managed Agents resources such as credential vaults. Data Access logs are off by default, which explains the gap.

To keep a record of such requests, the manager turns on Data Access logs for `claude.googleapis.com` in the project's audit log settings. She selects all the Data Access log types, because different routes use different ones.